**Decision guide: two ways to use a system message mid-conversation on the Claude API**

Two Claude API betas announced on September 1, 2026 work through system messages, and they differ in how long their effect lasts. The choice between them starts with what needs to change and for how long.

**Should effort be different from this point onward?** Per-message effort is the beta for that case. Place a system message with `output_config.effort` inside `messages`, and later turns run at the new effort. Making the change this way preserves the prompt cache. Check the model first: as announced, per-message effort works on Claude Fable 5.1, Claude Mythos 5.1, and Claude Opus 5 on the Claude API. Its beta header is:

```
mid-conversation-output-config-2026-07-01
```

**Should an instruction apply to this turn alone?** A turn-scoped system message fits here. Set `clear_at` to `next_user_message` on the system message, and it renders only for the current turn. The message is not removed afterward; it remains in history and costs no tokens there. The beta header for this feature is:

```
mid-conversation-system-clear-at-2026-08-21
```

**How the two compare.** An effort message looks forward, since it governs the turns that come after it. A message with `clear_at` set to `next_user_message` is limited to the turn in progress. Their cost-related properties also differ: the effort beta keeps the prompt cache intact, while the turn-scoped beta makes a past system message free of token cost as it sits in history.

For example, a developer who wants a different effort for the rest of a long session on Claude Opus 5 would use the first beta. One who wants a single reply formatted a particular way would use the second.